**How do I alert on broken policy helpers across our Claude Code fleet?**

Watch `managed_settings.helper.state` on the `claude_code.managed_settings_resolved` OpenTelemetry event, available in Claude Code v2.1.274 or later. It describes the policy helper configured by the selected MDM or file source.

`"ok"` means the helper's output is serving as the managed settings. `"none"` means there is no helper, or the source configuring it is neither an MDM policy nor a managed settings file.

Any of these values means the helper's most recent run failed, so alert on them: `"bad_path"`, `"not_a_file"`, `"exit_nonzero"`, `"timed_out"`, `"oversize"`, `"parse_failed"`, `"envelope_invalid"`, `"schema_rejected"`. A change in helper state mid-session produces a new event with trigger `"change"`.